Creating Workload Identity Federation resources on Claude Platform means staying inside two sets of bounds. Labels for issuers, rules and service accounts run from 1 to 255 characters and follow the pattern `^[a-z0-9-]+$`; this governs the `name` field. Token lifetimes run from one minute (`60`) to 24 hours (`86400`), expressed as whole seconds, with `3600` as the default. A value such as `30` or `90000` is refused when the request is made. The field for that lifetime is `token_lifetime_seconds`.